**Q: To detach a Claude Tag Bundle from a Slack channel, I pass the Slack channel's ID as `target_id`, right?**

No, the channel's ID is the wrong value. In the beta Detach Bundle endpoint for Claude Tag in the Claude API, `target_id` is the identifier of the Bundle Target, a string that starts with `btgt_`. It is never the identifier of the Slack channel, and never that of the Slack workspace either. Take the `btgt_` value from the response of Attach Bundle or List Bundle Targets and place it in the last segment of the path:

```
DELETE /v1/organizations/claude_tag/bundles/{bundle_id}/targets/{target_id}
```

The `bundle_id` segment holds the Bundle's identifier, which starts with `capp_`.